Replacing its old log tool left a car-wash subscription company with an empty database and a question: how much history of security sign-offs can the new collector backfill?

The Activity Feed of the Compliance API on Claude Platform keeps activities for 6 years. A collector of Security posture activities normally records the start time of each completed daily re-read, the once-a-day pass over the last 15 days. When no start is recorded, as on a fresh install, it can set `created_at.gte` as far back as it needs:

```text
activity_types[]=org_security_control_attestation_updated
& created_at.gte=2026-01-01T00:00:00Z
& order=asc
& limit=5000
```

An early date does not guarantee early records. The feed holds only the changes made since it began recording Security posture activities for the organization, so attestations changed before that point do not appear as activities.